Sigma's connector for Claude, listed in the Claude marketplace, can turn an analysis into something lasting. After exploring, searching, or querying Sigma data from the Claude interface, a user can have Claude build a Sigma workbook. The workbook saves the analysis in a dashboard, and the user can share it with others. One of the connector's tools is named `build_workbook`.